`/context all` is the Claude Code command for confirming that a CLAUDE.md file, the markdown file holding your persistent instructions, has loaded. Run it in a new session:

```
/context all
```

Then check the list under **Memory files** and look for your file there. It is a useful step after creating a project file at `./CLAUDE.md` or `./.claude/CLAUDE.md`.